Running Ruby code on version 3.1 or 3.2 in a `cloud` environment of Claude Managed Agents (beta) takes a shell switch, not an installation. By default `ruby` starts 3.3, but the two older versions are in the sandbox too, next to RubyGems and Bundler. To move the current shell to one of them, source that version's script. The scripts follow the name pattern `use-ruby-*` and can be found on `PATH`.